A water-sports rental company hosts the environment for Claude's Slack sessions on hardware it already owns. Its developer copies over a set of host refusals, tests one, and watches the request succeed.

Claude Tag domain entries, the allow and block rules in a Bundle, act only on requests that go through Agent Proxy. In a self-hosted environment, they apply only if the sessions send their requests through an Agent Proxy. Sessions that connect some other way are unaffected by the entries, however they are written.

The developer should first confirm how the sessions route their traffic, then send it through an Agent Proxy. The company can run one itself; the Claude Code documentation covers this under Self-hosted Agent Proxy. The entries are managed with the Claude Tag API, a beta that only Claude Enterprise organizations can use.